Amara handles budgeting for a small product team and wants to see, for each try at a task, whether it succeeded, how long it took and how many tokens it used. She is looking at `sweep.jsonl` and `baseline.jsonl` from the latency optimization results in the Claude Cookbooks repository.

Each line is one task attempt and carries what she needs. `correct` and `secs` cover the outcome and the time. Four token counts, the ones priced in the cookbook's `PRICE`, cover usage: `input_tokens`, `cache_write`, `cache_read` and `output_tokens`.

An attempt's model calls are broken out in four more fields, with one entry per model call: `call_secs`, `call_first_token_secs`, `call_output_tokens` and `call_thinking_tokens`. The last is the part of each call's output tokens that was thinking. Amara should not add it on top of `call_output_tokens`, which already includes it.